A 6x EBITDA multiple on a $2B business appears in one sample request for leveraged buyout (LBO) modeling: "Structure an LBO for a $2B enterprise software company at 6x EBITDA". A five-year horizon appears in another, for discounted cash flow (DCF) work: "Build a discounted cash flow model for Tesla with a 5-year projection". These are labeled LBO Model and DCF Model respectively, and both are example prompts on the Claude marketplace listing for the Financial Analysis plugin.